cosign 3 or later verifies an MCP tunnel release for Claude Enterprise with two commands per artifact: `cosign verify` for the signature and `cosign verify-attestation --type slsaprovenance1` for the provenance. The loop below applies both to the chart and to each image. Fill in the digests from the MCP tunnel releases page.

```bash
(
  set -- \
    --certificate-identity-regexp '^https://github\.com/anthropics/(mcp-gateway|tunnel)/\.github/workflows/publish\.yml@refs/heads/main$' \
    --certificate-oidc-issuer https://token.actions.githubusercontent.com
  for REF in \
    us-docker.pkg.dev/anthropic-public-registry/charts/tunnel@<chart-digest> \
    us-docker.pkg.dev/anthropic-public-registry/images/tunnel-gateway@<gateway-digest> \
    us-docker.pkg.dev/anthropic-public-registry/images/tunnel-client@<client-digest>
  do
    cosign verify "$@" "$REF" > /dev/null &&
      cosign verify-attestation --type slsaprovenance1 "$@" "$REF" > /dev/null &&
      echo "Verified $REF" || exit 1
  done
)
```